A wine importer's tasting-note tool opens a panel per worker agent. Panels opened late lack the early steps, and a patch that merged in history made some lines appear twice.

Both symptoms trace to one property of Claude Managed Agents (beta): a session thread's stream doesn't replay earlier events. The reliable order is to open the stream, then list the thread's events, then skip streamed events whose `id` the list returned. In the Python SDK:

```python
with client.beta.sessions.threads.events.stream(
    thread.id, session_id=session.id
) as stream:
    seen = set()
    for event in client.beta.sessions.threads.events.list(
        thread.id, session_id=session.id
    ):
        seen.add(event.id)
        print(event.type)
    for event in stream:
        if event.id not in seen:
            print(event.type)
```

An empty list isn't an error. For a workflow run's thread, the list can be empty right after `session.thread_created`, because the server writes the thread's first event after it.